**Q: Got a bare 409 uploading a plugin version, with no error code in it. Duplicate version? Bad archive?**

A `409` with no `error_code` points to timing. In the Claude Enterprise Plugins API, `POST /v1/organizations/plugins/{plugin_id}/versions` returns it when another operation on the same plugin is still in progress. That operation is either another upload to the plugin or a served-version change, such as a rollback to an earlier version. Retry shortly.

Look at `error_code` before retrying, because this endpoint has a second `409`. The one marked `skill_name_taken` is a naming conflict with an organization skill, and you resolve it by renaming the skill or removing the organization skill in claude.ai. An archive that breaks the upload requirements returns `400`, not `409`.